Priya negotiates contracts for a payroll software firm. On some days a customer sends her terms for handling its data, and on others she is the one reviewing a vendor's terms. Her playbook has a different half for each position, and she doesn't want the wrong one applied.

The `dpa-review` component of the Privacy Legal plugin, listed on the Claude marketplace, addresses that. It reviews a Data Processing Agreement (DPA) against the user's own DPA playbook. The listing says it auto-detects whether the user is the processor or the controller and then applies the right half of the playbook, so Priya doesn't have to pick the side herself. To start it, she can make a request such as "review this DPA", one of the phrases that the listing gives as a trigger.